# Choosing a name for a Claude Code plugin

A Claude Code plugin manifest, `.claude-plugin/plugin.json`, has two naming fields, and they do different jobs. Pick `name` for identity and `displayName` for what people read.

**The identifier.** `name` must be non-empty and should be kebab-case. It can't contain spaces, `@`, `:`, path separators, control characters, or bidirectional-formatting characters. Every component is namespaced under it: an agent called `reviewer` in the plugin `deploy-tools` shows up as `deploy-tools:reviewer`.

**The label.** If you want spaces or capitals, put them in `displayName`, such as `"Deploy Tools"`. The UI shows it in place of `name`, and it plays no part in namespacing or lookup. When the plugin is installed from a marketplace whose entry has its own `displayName`, the entry's value wins.

**Names that resemble Anthropic's.** Test each candidate against the rules that `claude plugin validate` applies. The check ignores case and counts a run of separators as one.

| Candidate | Outcome |
| :- | :- |
| Begins with `claude-`, `anthropic-`, `anthropics-`, or `cc-plugin-` | Error |
| Equals `claude`, `anthropic`, `anthropics`, `claude-code`, or `claude-mods` | Error |
| Has `official` next to `claude` or `anthropic` (`official-claude-tools`) | Error |
| Has `claude`, `anthropic`, or `anthropics` as a whole word elsewhere (`mcp-for-claude`) | Warning |

The error text is `Plugin name "<name>" is reserved: it passes as one of Anthropic's own`. The warning text is `Plugin name "<name>" reads as one of Anthropic's own`.

A name in one of the three error rows also blocks two authoring commands: `claude plugin init` and `claude plugin tag` both refuse it. Claude Code itself still installs and loads a plugin with such a name.